**I used `break` to stop a Ruby tool runner because I didn't want a tool call to execute. Later a new runner on the same thread ran it anyway. Why?**

That is how resuming works on a message thread (beta) in the Anthropic Ruby SDK. A tool runner that resumes a turn also runs the tool calls from earlier in that turn, even ones where a previous runner stopped with `break`. Those earlier calls are not in the message the runner yields, so inspecting that message won't reveal them.

When you need to choose which calls run, don't resume with `thread.tool_runner`. Finish the turn with `send_message`, which resumes when called with no messages, then find the turn's tool calls in `thread.messages` and answer them yourself.